**Full access to long command and tool output in Claude Code**

Truncating a long result leaves part of it unreadable. So that Claude could reach the entire content, Anthropic's terminal coding tool stopped truncating large outputs from bash commands and from tools and began writing them to disk, with file references giving access to the full output. This switch from truncation to disk storage was made in Claude Code version 2.1.2.